**Streamed responses that fail on a damaged event name in Claude Code**

If an event in a streamed response arrives with its name missing or damaged, Claude Code has a check that fails the response. That check can be disabled, at the cost that tool calls may execute with input that is incomplete. The control is the environment variable `CLAUDE_CODE_DISABLE_STREAM_DAMAGE_CHECK`; a value of `1` switches the check off, and Claude Code v2.1.337 is the earliest version that supports it.

```batch
set CLAUDE_CODE_DISABLE_STREAM_DAMAGE_CHECK=1
claude
```